**Q: Looking at a ten-turn Claude API transcript with adaptive thinking: six turns show thinking and four show none. Did my setting stop applying midway?**

A mix like that is normal and doesn't mean the setting was lost. Adaptive thinking (the `adaptive` thinking type) leaves the decision to Claude, which determines separately for each request whether to think before answering. A single conversation can therefore contain turns with thinking alongside turns without it. Write your application so that it handles both kinds of turn. How often thinking occurs also relates to effort, which sets how many tokens Claude spends on a response. Claude Fable 5.2, for instance, thinks before almost every reply at `high` effort and higher.